**Briefing: Pelanor and the results it reported with Claude**

*Who the company is.* Pelanor is a small software company based in Europe. Its product is an AI-powered FinOps platform, a tool for understanding and managing cloud costs. The platform uses Claude through the Claude Platform so that enterprises can understand their cloud spending instantly, in real-time natural language conversations instead of manual analysis.

*What the product delivers.* Anthropic's case study of Pelanor says the platform produces cost insights in seconds that previously took weeks of analysis. It also attributes costs at a fine grain, down to individual customers, features and code changes.

*Customer growth.* According to the case study, Pelanor went from 5 customers to 50 in six months, a 10x increase. Those customers span enterprises, government agencies and public companies. The case study credits the shift from static dashboards to intelligent analysis with fueling this growth.

*Share of new business.* Claude-powered features accounted for 40-50% of Pelanor's new business, which the case study also phrases as nearly half. The stated basis for this figure is what prospects prioritize during evaluations.

| Measure | Reported in the case study |
|---|---|
| Customers | 5 to 50 in six months (10x) |
| New business from Claude-powered features | 40-50% |
| Time to a cost insight | Seconds, previously weeks |
| Level of cost attribution | Individual customers, features and code changes |